A new hire at an insurance-quote startup is told to build on the agent server that the company runs. She searches for tutorials written for that server and wonders whether material about Anthropic's cloud service is any use.

It is. A self-hosted Claude Managed Agents server has the same API as the hosted Managed Agents service, and the hosted guides explain its core concepts and have examples for each feature. SDK and CLI examples call her server when she runs them in a terminal with two variables set. For the quickstart stack, from the directory that holds `.env`:

```bash
export ANTHROPIC_BASE_URL=http://127.0.0.1:8400
export ANTHROPIC_API_KEY=$(grep '^CMA_SERVER__API_KEY=' .env | cut -d= -f2)
```

cURL examples name `https://api.anthropic.com`, so she replaces that address with `$ANTHROPIC_BASE_URL` before running one. Some features also need a server setting first or a changed example. Web tools, for instance, must be turned on.